Large context windows and high-quality reasoning were the two qualities that led a major pharmaceutical company to choose Anthropic's models in 2023. The company was Bristol Myers Squibb, and 2023 is the year it began working with Claude, as Anthropic reports in its customer case study titled "Speeding up new medicine discovery."